`/infringement-triage` is a skill in the ip-legal (IP Counsel) plugin of Anthropic's claude-for-legal repository that flags the factors cutting each way in a trademark, copyright, patent or trade secret dispute. Among its stated limits, it names three things for which it is no substitute: survey evidence, damages experts and claim construction.